The Anthropic SDK for Rust Code of Conduct, published in the anthropics/anthropic-sdk-rust GitHub repository, leaves enforcement decisions to the project maintainers. A participant who violates it may be warned, temporarily banned, or permanently removed from project participation, as the maintainers determine. The document holds maintainers accountable too: those who do not follow or enforce it may face the same consequences.